**Q: If I pull a second folder into my Claude Code session with `/add-dir`, do its subagents come along too?**

They do. Adding a directory with either the `--add-dir` flag or the `/add-dir` command makes Claude Code load that directory's `.claude/agents/` folder as well, alongside the subagents of your current project. The subagent definitions stored there become available next to your own.

If your real goal is to reuse subagents across projects without adding a directory, you have two options. Put the files in `~/.claude/agents/`, where they're personal subagents available in all your projects, or share them through a plugin, whose `agents/` directory applies wherever that plugin is enabled.